**Reference sheet: the two groups of tools in the Intapp Celeste connector for Claude**

The Intapp Celeste connector is listed on the Claude Marketplace, where it is offered as a way for Claude to access Intapp Celeste products. The listing describes that access as secure and compliant. The connector provides 17 tools, the named operations that it makes available to Claude. Their names fall into two groups, depending on whether they begin with the prefix `dc_`.

| Group | Count | Tool names |
|---|---|---|
| With the `dc_` prefix | 10 | `dc_list_objects`, `dc_list_fields`, `dc_find_records`, `dc_entry`, `dc_lookup`, `dc_aggregate`, `dc_check_duplicates`, `dc_create_record`, `dc_update_record`, `dc_query` |
| Without the prefix | 7 | `search_companies`, `get_company_by_intapp_id`, `search`, `get_contents`, `find_similar`, `answer`, `research` |

The prefixed group is the larger of the two, with ten of the 17 tools. Two of its names begin with `dc_list_`, namely `dc_list_objects` and `dc_list_fields`. Three mention records: `dc_find_records`, `dc_create_record` and `dc_update_record`. The other five are `dc_entry`, `dc_lookup`, `dc_aggregate`, `dc_check_duplicates` and `dc_query`.

Seven tools carry no prefix. Of these, `search_companies` and `get_company_by_intapp_id` mention companies in their names. Three have single-word names: `search`, `answer` and `research`. The remaining pair is `get_contents` and `find_similar`. Note that `search` and `search_companies` are separate tools in the Intapp Celeste connector, each counted once in the total of 17.